**The `earnings-preview` Command in Claude for Financial Services**

Anthropic's financial-services GitHub repository, titled Claude for Financial Services, collects reference agents, skills and data connectors for investment banking, equity research, private equity and wealth management. Part of it is organized as vertical plugins, which bundle skills, slash commands and data connectors by financial-services vertical. The equity-research plugin includes a slash command named `earnings-preview`, defined in `plugins/vertical-plugins/equity-research/commands/earnings-preview.md`.

The file is short enough to read in full:

```markdown
---
description: Build a pre-earnings preview with scenarios
argument-hint: "[company ticker]"
---

Load the `earnings-preview` skill and build a pre-earnings analysis with consensus estimates, key metrics to watch, and bull/base/bear scenarios.

If a ticker is provided, use it. Otherwise ask the user which company is reporting.
```

The front matter between the dashed lines identifies the command. Its description reads "Build a pre-earnings preview with scenarios", and its argument hint, `[company ticker]`, shows that the expected input is a company's stock symbol.

Below the front matter come the instructions to Claude. The first directs it to load a skill that shares the command's name, `earnings-preview`, and to produce an analysis ahead of an earnings report with three components. These are consensus estimates (analysts' collective forecasts), key metrics to watch, and bull, base and bear scenarios (the optimistic, central and pessimistic cases).

The second instruction handles the input. A supplied ticker determines the company. When none is supplied, Claude is told to ask the user which company is reporting.

The repository's README states that nothing in it constitutes investment, legal, tax or accounting advice, and that outputs are drafts of analyst work product for review by a qualified professional.